A mobile puzzle game keeps its interface text in a GitHub repository, and the team wants Claude Managed Agents to begin localizing new strings whenever someone pushes. The developer has been hunting for the special payload format or headers that Anthropic expects GitHub's push notification to use.

There are none to find. A webhook sent by a third party to your server, including a GitHub push webhook, is ordinary application code on your side, and Anthropic defines no wire format for it. The developer writes a normal route in the game's backend, reads GitHub's request there, and calls `sessions.create()` to start the Managed Agents session.

Managed Agents webhooks are a separate feature that runs from Anthropic to your server and reports session and vault state. The `whsec_` signing secret and `client.beta.webhooks.unwrap()` belong to those deliveries from Anthropic, so they go on a route that receives Anthropic's notifications.